Picture roles whose trust policies look right, yet the Claude Console's **Test setup** stops at the IAM roles. One possible cause sits above the account: AWS is refusing requests from Anthropic's account `804820989669` to assume those roles. That refusal comes from a resource control policy (RCP) in your AWS organization that denies AWS STS actions to outside principals. Under such a policy, customer-owned storage on Amazon S3 (part of the Enterprise Frontier Safeguards beta) keeps failing the test until Anthropic's account is added as an exception.